Shoppers in a hardware chain's aisles use a phone assistant built on Claude to ask which screw suits drywall or brick. The answers pass the team's accuracy checks, but the response-time check keeps failing. The developer has shortened the instructions four times, and a fifth rewrite is on the sprint board.

That rewrite may be aimed at the wrong target. In a Claude application, an unmet success criterion or a failing eval (an empirical test against the criteria) does not always call for prompt engineering. Latency and cost are good examples, because choosing a different model is sometimes the easier way to improve them. The developer can keep the current prompt, try it on another Claude model, and rerun the same speed and accuracy checks. A model switch helps only in some cases, so the test results should settle the choice.